A release engineer at a small software company is tired of editing the team's Zoom app by hand. She wants a pipeline that sets up a test app, pushes changes from the app's definition, and removes the test app afterwards.

One classic OAuth scope, or named permission, lines up with those three steps. The Zoom plugin for Claude in anthropics/knowledge-work-plugins lists `marketplace_app:write`, described as "Edit marketplace app", with exactly three APIs:

- Create apps
- Update an app by manifest
- Deletes an app

The pipeline creates the test app with the first, applies the manifest (the app's definition) with the second, and cleans up with the third. Validating or exporting a manifest is not on this list. Those APIs appear under `marketplace_app:read` and `marketplace_app:read:admin`, so a validation step would draw on one of those scopes.